The self-hosted form of Claude Managed Agents runs on a server that you operate, and that server exposes the same API as Anthropic's hosted Managed Agents service. Access has to be requested, and the place to ask is your Anthropic account team. People who already belong to a Claude Console organization that has access skip the request: they sign in to the Claude Console at https://platform.claude.com and switch to that organization.